EFS (Enterprise Frontier Safeguards, in beta) doesn't hand its duties to the vendor when a company uses Claude through that vendor's product. The customer company is the holder of its own bucket and key, and the vendor's part is to help set them up. Reviewing each Safety Case falls to the customer's team as well. One gap to plan for is that Enterprise Data Controls doesn't extend to requests made through a vendor.